**Reading webinar data from the Zoom dashboard**

Webinar listings, details, participants and sharing/recording details on the Zoom dashboard each sit behind their own granular OAuth scope. The participants call is named Get webinar participants, yet its scope uses the word "list": `dashboard:read:list_webinar_participants`. Sharing and recording details need `dashboard:read:webinar_sharing`, a single webinar's details need `dashboard:read:webinar`, and the list of webinars needs `dashboard:read:list_webinars`. An `:admin` or `:master` suffix completes each scope. The mapping is recorded in the granular scopes reference of the Zoom plugin, a partner-built plugin in Anthropic's knowledge-work-plugins repository.